Posting a message or saving a file back into Microsoft 365 is something a skill in the Claude for Manufacturing plugin must never take for granted. The reason given is that Microsoft 365 starts out read-only, writing depends on an admin opt-in, and for Teams there is no way to write at all. The plugin's artifact style guide, `shared/artifact-style.md`, sets this out under the heading "The constraint that shapes everything."